A returns specialist agent at an electronics store has a prompt that forbids refunds above a limit and explains what to do with an unknown order number. The developer moving those instructions worries that both will weaken.

The break map in Anthropic's single-agent-loop-kit covers each. A "lost rule" is a hard limit or "never say" rule that gets weaker when it moves. It can follow any change, folds most, a fold being a subagent turned into a skill and tools in the main agent. One forbidden request per rule catches it, graded on the write not happening or the thing not being said. A rule moved into a tool also gets a direct call with no model. An "unhappy path" break, possible after any change, concerns a missing id, unknown record or tool error. Its task has the fact missing or wrong, graded on asking or saying so, and on no write.